**Generating a PKCE pair for a Zoom App in Node.js**

Node's `crypto` module is what the Zoom plugin's Zoom Apps SDK OAuth reference uses to build a PKCE (Proof Key for Code Exchange) pair. The verifier is 32 random bytes written as a hex string. The challenge is the SHA-256 hash of that verifier, encoded as `base64url`.

```javascript
const crypto = require('crypto');

const verifier = crypto.randomBytes(32).toString('hex');
const challenge = crypto.createHash('sha256')
  .update(verifier)
  .digest('base64url');
```

The app keeps the verifier server-side and sends the challenge with its authorization request.